**A nightly job that has nothing to say to Claude**

Hana administers a shared build server and scheduled `claude -p --maintenance` to trigger her cleanup hook in Claude Code. She wrote the command with no prompt, since she only cared about the cleanup script.

The `-p` flag selects non-interactive mode, and starting or continuing a conversation with it requires a prompt. Hana can pass one as an argument or pipe it on stdin:

```bash
claude -p --maintenance "List what remains in the cache folder"
echo "List what remains in the cache folder" | claude -p --maintenance
```

Two cases let her omit the prompt. One is a `SessionStart` hook, a handler that runs when a session begins, returning `initialUserMessage`, a string used as the first user message. The other is resuming a session that has a deferred tool call. Neither applied to Hana, so she added the argument.